# Questions and answers: retries after a denial in Claude Code auto mode

*These answers concern `PreToolUse` hooks, which run before a tool call, in sessions where auto mode's classifier reviews calls.*

**My hook rewrote a call and auto mode denied it. Is the work lost?**
A denial reading "a hook changed this call's input after auto mode reviewed it" can be followed by Claude issuing the changed call again, which gives the server a chance to review it. Your hook needs no edit unless Claude's reply tells you that auto mode couldn't check the call.

**Can a hook rewrite input without causing that denial?**
Often, yes. In interactive terminal and VS Code sessions on a direct connection to the Anthropic API, a `command` hook in settings or a plugin's hooks file can change calls to six tools without it: Bash, PowerShell, Monitor, Edit, Write, and NotebookEdit.

**So those tools never see it?**
They still can. Examples include a response in which any hook changed an earlier call, and a Bash command that asks to run outside the sandbox.

**I return `"ask"` for `SubagentHandback`, yet nobody is prompted. Why?**
`SubagentHandback` delivers a subagent's report, and in auto mode no prompt appears for it. The call runs even when the classifier objects. Returning `"deny"` is the way to stop it.

**Does a subagent try again after that `"deny"`?**
Claude Code tells the subagent, at most three times, that its report wasn't delivered and that it should call the tool again.

**What if my hook denies every attempt?**
The subagent ends without delivering a report through `SubagentHandback`. The conversation that was waiting on it gets a note explaining that.